A construction estimating product takes scanned floor plans and answers questions about room dimensions. The measurements are printed in very small type. The developer's workaround is to guess which corner matters, cut it out, and send it along with the plan, but the guess is often wrong.

A crop tool hands that choice to Claude Fable 5.1. The tool returns a chosen region of the image, cropped and enlarged, which lets the model examine specific details in more depth. It also scales test-time compute, the computation spent while answering a request, with image tokens. This fits how Claude Fable 5.1 handles complex visual inputs: it does its best work when it can iteratively analyze, crop, and visually verify what it sees. For the floor plans, the model can request the area around one room and read the enlarged dimensions before it replies.